**Where the output of a successful batch request is**

To read the output of a request that went through in a Claude API Message Batch, first check that the line's `result` has `type` equal to `"succeeded"`. The output itself is a `Message` object nested one level down in that `result`. The field that holds it is named `message`, and the enclosing object is a `MessageBatchSucceededResult`.